An `AttributeError` while fetching a request ID in the Anthropic Python SDK can mean that `_request_id` was read in the wrong place. Nested objects and messages built from a stream both raise that error; the top-level object is the place to read the property. Code that uses the streaming helper gets the ID from the stream object within the `with` block, under the name `stream.request_id`:

```python
message = client.messages.create(...)
print(message._request_id)  # top-level object

with client.messages.stream(...) as stream:
    print(stream.request_id)
```

Here `client` is an `Anthropic` client, and each ellipsis stands for the request parameters.